A plugin marketplace that pins each external entry to a commit SHA needs a way to move those pins forward as upstream repositories change. In the anthropics/claude-plugins-community repository, that nightly job is done without a bot account or GitHub App, by a composite GitHub Action that pairs with the `validate-plugins` action. The refresh action is named `bump-plugin-shas`, and its README summarizes it as "Nightly bot-free SHA refresh for external marketplace entries."